**Getting organization plugins and skills into Claude Desktop**

An organization has two ways to distribute its own plugins and skills to Claude Desktop. One goes through the filesystem, using a directory named `org-plugins/`. The other goes over the network and suits deployments that already run a bootstrap server, the endpoint that answers each user's configuration request. For network delivery, include the `allowedPluginMarketplaces` key in the bootstrap response.